**Q: Planning a self-hosted sandbox for Claude Managed Agents on Google Cloud, the Anthropic managed offering. Can I just deploy a ready-made worker?**

On Claude Models on Google Cloud (Anthropic managed), you write your own worker instead of running a prebuilt one. The worker is the program in a self-hosted sandbox that carries out the agent's bash and file tool calls on your machines and returns each result; it can serve custom tools too. Budget development time for it when planning your Claude Managed Agents (beta) deployment.

One detail matters as you build it: on this platform the worker authenticates with the platform's credentials, not an environment key. If your tools don't need to run on infrastructure you control, a cloud environment avoids the work, because Anthropic runs the sandbox.